Why did my expiry period reset after I reran Terraform? With Enterprise Frontier Safeguards (beta) customer-owned storage on Amazon S3, the number of days you chose for Safety Case files and team responses holds only if you supply it on every apply. Leave it off once, and the period goes back to the default, 2,555 days or about 7 years. The input to include each time is `review_expiry_days`, which the CloudFormation template names `ReviewExpiryDays`.